An engineer on an IT help desk bot wants declined questions to be retried on a different Claude model automatically. He knows the Messages API has a `fallbacks` parameter for this and needs to know what else the request must carry.

The feature is server-side fallback, which reruns a refused request on another model within one API call. It is in beta, so each request must send the beta `server-side-fallback-2026-07-01`. Sending it once at the start of a chat is not enough, since the requirement applies per request. In the Python SDK, he calls the beta method `client.beta.messages.create` and passes the name in `betas`:

```python
client = anthropic.Anthropic()

response = client.beta.messages.create(
    model="claude-opus-5-6",
    max_tokens=1024,
    fallbacks="default",
    messages=[
        {"role": "user", "content": "Why does my VPN keep disconnecting?"}
    ],
    betas=["server-side-fallback-2026-07-01"],
)
```